**Q: Baseline's done. What does the single agent loop kit recommend next, and on what grounds?**

The single agent loop kit (anthropics/single-agent-loop-kit) closes its Baseline step with a check-in, and the Recommend part of that check-in names the first change from the worklist, meaning the list of planned changes to the multi-agent system. It explains why that change was picked to go first and ties the choice to the measurements by saying what the baseline run shows about it. One example is identifying which currently failing task the change should fix. There is an exception: if chains of agents that run together are uncovered by the eval, the recommendation is to add tasks for them and run those on the unchanged system first.